**Worked example: the earliest-created user profiles on Claude Platform on AWS**

A developer on Claude Platform on AWS wants to see which user profiles in the organization were created first. The beta List User Profiles endpoint, `GET /v1/user_profiles`, can answer this with one query parameter.

Sorting depends on `order_by`, which selects `created_at` or `name`, and on `order`, which is `asc` or `desc`. Since `order_by` already defaults to `created_at`, it can stay unset. The default direction is `desc`, so the developer adds `order=asc`:

```bash
curl "https://aws-external-anthropic.$AWS_REGION.api.aws/v1/user_profiles?order=asc" \
    -H 'anthropic-version: 2026-10-21' \
    --aws-sigv4 "aws:amz:$AWS_REGION:aws-external-anthropic" \
    --user "$AWS_ACCESS_KEY_ID:$AWS_SECRET_ACCESS_KEY" \
    -H "x-amz-security-token: $AWS_SESSION_TOKEN" \
    -H "anthropic-workspace-id: $ANTHROPIC_AWS_WORKSPACE_ID"
```

The region appears twice, once in the host name and once in the `--aws-sigv4` value. The access key ID and secret access key are passed through `--user`, and the session token travels in `x-amz-security-token`.

Among Anthropic's own headers, the endpoint accepts `anthropic-version`, `anthropic-workspace-id` and `anthropic-beta`, each marked optional. This command uses the first two.

The third header matters if the developer later adds `enforcement_status[]`, the query parameter that filters profiles by their enforcement status. Under the beta header `user-profiles-2026-09-04`, or any earlier one, the endpoint refuses that filter and returns `invalid_request_error`. Before extending the command with the filter, the developer checks which beta value, if any, the request sends.